# Code review: `options` and a shell-form hook in a Claude Code plugin

The change adds a fixed-choice field to `userConfig`, the settings Claude Code prompts for when a plugin is enabled:

```json
"tone": {
  "type": "string",
  "title": "Tone",
  "description": "Voice for generated replies",
  "options": ["neutral", "warm", "formal"],
  "multiple": true
}
```

It also adds this hook:

```json
{
  "type": "command",
  "command": "\"${CLAUDE_PLUGIN_ROOT}\"/scripts/process.sh ${user_config.tone}"
}
```

**1. Blocking: `multiple`.** A field with `options` has to be a `string` that is neither `multiple` nor `sensitive`. Remove that line.

**2. Blocking: no fallback.** The field needs a `default` taken from the list, such as `"default": "neutral"`, or `required: true` to force a choice. It has neither. Breaking any `options` rule stops the whole plugin from loading.

**3. Labels pass.** Each option must be a plain label between 1 and 64 characters long. Run `claude plugin validate` in your shell to see anything else it rejects.

**4. Compatibility.** Declaring `options` on even one field means people running Claude Code before v2.1.271 can't load the plugin. Confirm that is acceptable.

**5. Blocking: the hook.** This is a shell-form command, and `${user_config.*}` is rejected there, just as it is in monitor commands and MCP `headersHelper`. A shell would re-parse the inserted text, so the hook errors out and doesn't run.

**Suggested fix.** Drop the argument and have `process.sh` read `$CLAUDE_PLUGIN_OPTION_TONE`. Hook processes receive every option as `CLAUDE_PLUGIN_OPTION_<KEY>`, with the key in capitals. The alternative is an exec-form hook that passes `${user_config.tone}` through `args`.